A maintainer of a documentation site runs a GitHub Actions workflow that calls Claude to draft release notes. He has been pasting a key into the repository's secrets and would prefer that Anthropic recognize the tokens GitHub itself issues to the workflow.

Workload identity federation (WIF) in the Admin API fits this, and it begins with registering GitHub Actions as an issuer, the party whose tokens are accepted. In the Python SDK (releases from August 26, 2026 on):

```python
issuer = client.beta.organization.federation.issuers.create(
    name="github-actions",
    issuer_url="https://token.actions.githubusercontent.com",
    jwks={"type": "discovery"},
)
```

The returned `issuer.id` is later passed as `issuer_id` to `client.beta.organization.federation.rules.create`, which says which tokens match and which service account they target. Issuer endpoints reject API keys, so his setup script needs an `org:admin` OAuth token in `ANTHROPIC_AUTH_TOKEN`, with `ANTHROPIC_API_KEY` unset because the key wins when both are present.